A family office analyst notices tokens the office sold off entirely still listed in its holdings export and asks what else might be off. One checklist in the playbook of `tres-report-analyzer`, a skill in the TRES Finance plugin for Claude Code, covers three reports: Asset Balances, Historical Balance Format and Asset Balances V2. Zero-balance entries with non-zero cost basis are fully disposed assets still showing in the ledger. From the pivot tabs, such as By Asset or By Wallet, Claude is told to report total portfolio fiat value and the top 10 holdings by fiat value. From `raw_data` it reports negative balances, unverified tokens (Is Verified = False), entries with missing prices (fiat value = 0 but token amount > 0), Reconciled versus Not Reconciled counts, and total unrealized gains or losses.